You hold a checkpoint that your organization's Access Transparency log signed earlier, and the log is now unable to show that it extends that checkpoint. An append-only log should still contain everything the checkpoint covered, unchanged and in the same order. Your verifier should therefore not file this situation as a mistake in how the beta Compliance API consistency endpoint was used. The correct classification is a verification failure.